**Spotting WSL policy failures on the collector**

An administrator monitoring Claude Desktop from a collector can see when Claude Code in a WSL (Windows Subsystem for Linux) Code session doesn't apply the organization's policy values and a policy limit is missing. This applies to Claude Desktop 18.19841.0 or later. The event to look for isn't `desktop_local_policy_check_failed`, which covers sessions on the device itself. Although its name mentions SSH, the event for WSL is `desktop_ssh_policy_check_failed`, and the value `wsl` in `backend_kind` marks the WSL case.